**Lost cache hits after a follow-up message in a thinking conversation**

A conversation may get prompt cache hits until the user sends a message that isn't a tool result, and then miss on part of the message history. The miss starts at the position of the earliest thinking block (a block of Claude's reasoning) that was removed, and it covers everything after that point. In the Claude API the cause is thinking stripping, the default on models that hold only the current turn's thinking. Claude Haiku 4.5 is one, as are Claude Sonnet 4.5, Claude Opus 4.1, Claude Opus 4 and Claude Sonnet 4 where still served.